**Can I get details on one grant without losing the chart Claude drew?**

Yes. Click any point on the grant options chart in Claude.ai chat, and Claude expands that grant's full profile underneath. The chart stays where it is, so you can read the details with the overall picture still in view.

Asking in words works too. Name the dot and list what you want to know:

```text
The NSF CAREER dot — open it up. Deadline, page limits, what makes an application competitive.
```

Before you write the application, confirm the details for that grant on the program's own page, especially if Claude supplied the chart's numbers without a spreadsheet from you.